# How to run a prospecting conversation with the Common Room plugin

The partner-built Common Room plugin in the GitHub repository anthropics/knowledge-work-plugins includes a prospect skill. These steps follow the instructions that the skill's Common Room Prospector usage guide gives Claude.

1. **Match the goal to an object type.** For territory planning and top-of-funnel list building, the guide recommends `ProspectorCompany`, the type for net-new companies. For prioritizing warm accounts, expansion candidates and intent signals, it recommends `Organization`, the type for accounts already in the Common Room workspace.

2. **Ask when the request is ambiguous.** Some requests could apply to both types. The question the guide supplies for that case is: "Are you looking for net-new companies, or filtering accounts already in your workspace?" The first option in the question corresponds to `ProspectorCompany` and the second to `Organization`.

3. **Search on what the user said.** Under the heading of iterative refinement, the guide's starting point is the user's initial criteria.

4. **Report the count first when results are large.** The threshold is 50 or more results. Claude is to state the number and offer a way to narrow it, as in the guide's example: "I found 500 results. Want to narrow by size or tech stack?"

5. **Treat follow-ups as adjustments.** When the user answers with a refinement, such as a company size or a tech stack, Claude is to accept it as a change to the filters rather than a fresh search.

Steps 4 and 5 work as a pair, since the count invites a refinement and the refinement then modifies the filters already in use.